# Design note: what to plan for under each label in the Claude connector directory

This note is for authors designing an MCP (Model Context Protocol) server for the Claude connector directory, where a listing is labeled Community by default and may later be escalated to Verified review. Four decisions are worth settling early.

**Build to the full criteria from the start.** Expecting a Community label gives no exemption from the connector pre-submission checklist, which applies to all directory servers, Community and Verified alike. A catch-all `api_request` tool with a `method` parameter is rejected, as is a tool description that tells Claude how to behave. Connectors that transfer money or generate images, video or audio through AI models aren't accepted.

**Treat two MCP App features as conditional.** If the connector includes an MCP App, its embedded websites and entry points are reserved for Verified listings in the directory. While the listing is Community, users go without them, so consider what the connector offers through its tools alone.

**Decide how newcomers get an account.** An author can add Claude as a sign-in option. With it, a person who is connecting the connector can use their Claude account to sign up for the author's product at that moment.

**Be ready to grant test access.** For a connector that needs sign-in, escalation to Verified review brings an email from an Anthropic reviewer asking the author for test access. Deciding in advance who on the team answers that email makes the request easier to handle.